Kristy Crabtree of the International Rescue Committee (IRC) advised organizations adopting AI to get a cross-functional team together where they can. She gave two reasons in her Q&A with Anthropic about the IRC's Claude dashboard pilot in Burkina Faso. First, such a team will build something better than a person would have built alone. Second, people will be bought into the process, because they developed their own judgment as part of it. Crabtree is the IRC's Global Lead of Technology for Programs.